The `exp` claim marks when a JWT expires, and Anthropic checks it during a Workload Identity Federation token exchange with a 30-second allowance for clock skew. Once `exp` lies further in the past than that window, the exchange returns `401 authentication_error`. Two things need confirming: that the identity provider is projecting a fresh token, and that the Anthropic SDK is rereading the token file.